**A credit review prompt for Claude**

The recommended prompt for a credit review in Claude Cowork names the deal, lists the steps, and closes with a line that puts review ahead of any edit:

```
Steps:
• Pull three years of financials and peer spreads from S&P Global
• Read the underwriting workbook in the deal folder and flag where ratios trip policy
• Tell me which assumptions in the model don't match what's in the statements
• Give me a brief I can take into Excel — cell refs, what to change, why

Show me the exceptions before I touch anything.
```

The first step relies on the S&P Global connector being enabled.